"Stop babysitting your agents", a session at Code w/ Claude 2026, was described as showing one Claude Code routine built end to end. Its description also said that attendees would learn three kinds of decisions behind any routine: the trigger, the context and the steering. Routines, by the same description, are what turn Claude Code into a proactive teammate that reads a repository and opens a pull request.